**`billing_error`, turn limits and model request errors with async tools**

Four stops behave alike on the primary thread of a Claude Managed Agents session (beta) with async tools:

* `billing_error`
* The tool use limit (`tool_use_limit_reached_error`)
* The compaction limit (`compaction_limit_reached_error`)
* Another `exhausted` error from a model request, meaning a `session.error` whose `retry_status` type is `exhausted`

After each, new calls from scripts can run. Your next message leaves scripts open, and the agent can read it before they end. Following a `billing_error`, the `auto` permission policy can deny a call because of the error.